ASCII-only domain names are what belongs in `allowed_domains` and `blocked_domains`, the allow and block lists of the Claude API's web tools. Unicode characters in a domain name can bypass these filters through a homograph attack, in which a different domain looks identical to a familiar one. For instance, `аmazon.com` spelled with a Cyrillic `а` is a separate domain from `amazon.com`. Lists that already exist should be audited for non-ASCII characters.